**Q: Hit my Claude Fable cap midweek on a premium Team seat. Locked out until it resets?**

You have two ways to continue. On premium Team seats, premium seats on seat-based Enterprise plans, and the Max and Ultra plans, the Fable limit arrives once you've spent 50% of your weekly usage limits on Claude Fable models (Fable 5.2, 5.1, or 5). From that point you can:

- Keep using Fable models with usage credits, which let you pay for usage beyond what your plan includes.
- Switch to another Claude model and keep working within your plan's usage limits.

Pick credits if you want to stay on Fable for the task at hand. Switch models if you'd prefer to stay inside what the plan already covers.